**Q: Zoom Video SDK, Windows, C++. Which interface do I implement to get raw video frames?**

Implement `IZoomVideoSDKRawDataPipeDelegate`. The Zoom plugin's `video-sdk/windows` skill shows a class that derives from it and overrides two callbacks. `onRawDataFrameReceived(YUVRawDataI420* data)` is where you handle each incoming frame, which arrives as YUV420 data. `onRawDataStatusChanged(RawDataStatus status)` is where you react to the video being turned on or off.

```cpp
class VideoRenderer : public IZoomVideoSDKRawDataPipeDelegate {
public:
    void onRawDataFrameReceived(YUVRawDataI420* data) override {
        // Convert YUV420 to RGB and render
    }

    void onRawDataStatusChanged(RawDataStatus status) override {
        // Handle video on/off
    }
};
```

An instance of this class is then passed to the `subscribe` method of the user's raw data pipe. The skill also warns that SDK callbacks run on SDK threads and should not perform heavy operations.